Bidding runs all day at an online auction house, so its developer has been waking at 4 a.m. to update the one Docker host that connects Claude to the lot database.

A Claude Enterprise MCP tunnel on a single Docker Compose host can take a change with no gap. The method is overlap: he starts a second Compose project from the same directory while the first one keeps serving, checks it, and stops the first project last.

Four conditions must all hold:

- The tunnel is below its tunnel client limit.
- `docker-compose.yaml` defines no service besides `setup`, `mcp-proxy` and `tunnel-client`.
- That file contains no `name`, `networks`, `ports`, `container_name` or named volume.
- His MCP servers don't use the first project's Docker network, because the second project gets a network of its own.

If one condition fails, he deploys the change with a gap.